A product manager at an online furniture shop wants support staff and shoppers to browse the website together, with the shopper starting the session. She needs a starting point to hand to her developers.

The Zoom plugin in Anthropic's knowledge-work-plugins GitHub repository, under `partner-built/zoom-plugin`, covers this. It is a Claude plugin for planning, building, and debugging Zoom integrations, and it includes a `cobrowse-sdk` skill with a "Get Started" reference. That reference explains how to set up collaborative browsing on a website by integrating the Zoom Cobrowse SDK for customer-initiated sessions, which matches her plan for shoppers to begin each session.

Her developers can find the file at `partner-built/zoom-plugin/skills/cobrowse-sdk/references/get-started-official.md`. It also links to Zoom's Cobrowse docs at https://developers.zoom.us/docs/cobrowse-sdk/get-started/.